**I have a pile of unrelated research questions to run through the Claude Agent SDK in Python. Should they share one session?**

Use `query()` for them. In the Claude Agent SDK, `query()` is stateless: it creates independent sessions, so one question doesn't inherit context from another. It is the right choice in three situations:

- The research questions are independent of each other.
- You want to process unrelated tasks in parallel.
- Each run needs fresh context.

A batch such as one question on a competitor's products and another on an unrelated bug report fits all three. If a later question has to build on what an earlier one found, switch to `ClaudeSDKClient`, which keeps conversation state across multiple queries.